A standardized interface that enables AI models to interact with applications is how the Zoho Analytics plugin listing in the Claude marketplace characterizes the Model Context Protocol (MCP). According to the same listing, this protocol is implemented by a server that carries a Beta label, and that server is named the Zoho Analytics MCP Server.